One shared test suite covers every cloud that a customer-support platform uses to reach Claude. A test sends a well-formed but invented customer ID and asserts that the call fails. The developer assumes every platform will respond the same way.

The ID in question is a user profile ID, which attributes a request to an end customer. Cloud platforms offering Claude validate it differently, and only some check it on every request. On Microsoft Foundry deployments hosted on Anthropic, a request carrying the ID of a profile from your Claude API organization returns a `400` until the link between organizations exists. Amazon Bedrock (on requests that can carry an ID) and Claude Models on Google Cloud (Google managed) reject a malformed ID with a `400`, yet a success there doesn't confirm the ID matches one of your profiles. The suite needs separate expectations per platform.